During a staff meeting, a first-year art teacher asks a colleague a simple question. If he uses an AI assistant to plan his units, will his chats be used to train the model, and does he have to find a setting to stop that? For Claude for Teachers, Anthropic's free offering for US K-12 educators and districts, model training is off by default for every verified educator account. Because off is the default, a verified educator starts in that state without changing anything. Anthropic puts it this way: "Your conversations stay yours." Both listed plans, the one for verified US K-12 teachers and the one for schools and districts, also state that models are never trained on conversations.